The Email Template Design – Automations.app plugin, which builds reusable, responsive HTML email templates, includes 13 skills according to its Claude marketplace listing. Those skills fall into four areas: template design, accessibility, QA and export. On the question of sign-up, the listing states: "No account is required to create or export HTML."